# Design note: digests from verification to deployment in MCP tunnel upgrades

A Claude Enterprise MCP tunnel upgrade identifies each artifact by digest, a `sha256:` value, and carries that digest through every stage.

The chain starts with signatures. Anthropic's release workflow signs the Helm chart, the `tunnel-gateway` proxy image and the `tunnel-client` image. Since Docker, Helm and Argo CD don't check them, the operator does so ahead of each install or upgrade, using cosign 3 or later. Both `cosign verify` and `cosign verify-attestation --type slsaprovenance1` run with these flags:

```
--certificate-identity-regexp '^https://github\.com/anthropics/(mcp-gateway|tunnel)/\.github/workflows/publish\.yml@refs/heads/main$'
--certificate-oidc-issuer https://token.actions.githubusercontent.com
```

They run against three references:

```
us-docker.pkg.dev/anthropic-public-registry/charts/tunnel@<chart-digest>
us-docker.pkg.dev/anthropic-public-registry/images/tunnel-gateway@<gateway-digest>
us-docker.pkg.dev/anthropic-public-registry/images/tunnel-client@<client-digest>
```

Preparation then ties the deployment to those values. For Helm, the chart is rendered in the directory holding `values.yaml`:

```bash
helm template mcp-tunnel \
  oci://us-docker.pkg.dev/anthropic-public-registry/charts/tunnel:<chart-version>@<chart-digest> \
  -n mcp-tunnel \
  -f values.yaml > rendered.yaml
```

The upgrade proceeds only when each `image` in the output has a digest verified or built for this release.

Docker Compose holds the digests in `.env`, under `PROXY_IMAGE` and `TUNNEL_CLIENT_IMAGE`. A self-built image already rebuilt and pinned for the new release stays as it is, and other images receive the new digest. The daily renewal runs the `PROXY_IMAGE` image as well, so only verified or self-built digests are acceptable.

When the change is applied on Kubernetes, the chart version and digest are used and recorded for later changes. A lone Docker Compose host can keep serving through the no-gap procedure for applying the change.